**Validate External Key (Claude API, beta)**

Validate External Key is the beta endpoint of the Claude API that validates an external key config against the customer's KMS (key management service). It is called with `POST`, and its path consists of the config's own path followed by the segment `/validate`:

```
POST /v1/organizations/external_keys/{external_key_id}/validate
```

Here `{external_key_id}` is the ID of the external key config to be validated.